A meaningful share of what enterprise security tools detect can be caught at no cost on public repositories, with only minutes of setup, Anthropic says. The tools it has in mind are three offered by GitHub: Dependabot, secret scanning and CodeQL. Anthropic recommends turning them on to small organizations, solo developers and open-source maintainers with no security team in "Preparing your security program for AI-accelerated offense."